**Same settings on every targeted device**

When every device in a group receives exactly the same Claude Desktop settings, and a second group with other values needs a profile of its own, the whole configuration is living in a file pushed to the devices. That file is an exported `.mobileconfig` or `.reg` profile, or the configuration file used on Linux, a beta platform. In Claude Desktop on third-party (3P), the app's managed third-party inference setup, this approach is the MDM profile delivery model.